Whether a Claude Enterprise invite can still be taken back depends on its status. While it is `pending`, the Admin API can withdraw it and disable the emailed link. After the person has joined (`accepted`), the attempt fails with 400 and the right step is removing the member. An `expired` invite gives a 400 too. The withdrawal needs the `write:members` scope and uses `DELETE /v1/organizations/invites/{invite_id}`, or `client.organization.invites.delete(invite_id)` in the Python SDK.